Priya builds a language-tutoring chat on the Claude API in Python. After she turned on prompt caching, her counter for conversation size started reporting small numbers, because it added only `input_tokens` and `output_tokens`. Her code no longer noticed when a lesson was getting long.

The Claude Cookbook recipe "Session memory compaction" (published January 16, 2026, using the Anthropic Python SDK and `claude-sonnet-4-6`) handles this in the `chat()` method of its `InstantCompactingChatSession` class. Tokens read from the cache still count toward the context, so the method adds them in:

```python
cache_read = getattr(response.usage, "cache_read_input_tokens", 0) or 0
total_input = response.usage.input_tokens + cache_read
self.current_context_window_tokens = total_input + response.usage.output_tokens
```

The `getattr` default covers a missing `cache_read_input_tokens` attribute, and `or 0` covers a value of `None`. With all three numbers summed, Priya's thresholds for summarizing the conversation compare against a total that includes cached input.